Managed Agents, one of the two Claude Platform APIs listed for multilingual support alongside the Messages API, keeps that support always on. Multilingual support is Claude's capacity to process text and respond in many languages, and it applies to all models used with Managed Agents. The platforms that list Managed Agents for it are the Claude API, Claude Platform on AWS, and Claude Models on Google Cloud (Anthropic managed).